Twenty minutes was the time one support software company needed to move onto Claude when a critical outage struck a competitor, Anthropic reports in a customer case study. The outage ran five to six hours, and by co-founder John Wang's account the company's customers were not disrupted, because every large language model (LLM) workflow was shifted to Claude in real time. The company was Assembled, maker of Assembled Assist.